**Same Claude API code, two results: with a cache marker on the final message block plus the request-level `cache_control`, one config runs fine and the other returns 400. What differs?**

Compare the TTLs (cache lifetimes). When the last block has its own explicit `cache_control` marker and the top-level field for automatic caching is set as well, equal TTLs are accepted and automatic caching simply does nothing. Unequal TTLs are a 400 error. Both default to 5 minutes, so setting `ttl: "1h"` on just one creates the mismatch, as in this failing JSON fragment:

```json
{
  "cache_control": {"type": "ephemeral", "ttl": "1h"},
  "messages": [
    {"role": "user", "content": [
      {"type": "text", "text": "<latest turn>", "cache_control": {"type": "ephemeral"}}
    ]}
  ]
}
```

Align the two TTLs, or drop the marker from the last block.